Section 10.2 of Anthropic's clinical-trial-protocol skill (anthropics/life-sciences repository) lists six circumstances for ending a study early. The first is an unacceptable safety profile, where the rate or severity of serious adverse events (SAEs) exceeds acceptable risk. The others are futility shown by interim analysis, external data that make the study obsolete or unethical, a request from FDA or another regulatory body, a sponsor decision for business, financial or strategic reasons, and inadequate enrollment within a reasonable timeframe.